**Identifying exports limited to a member's own data**

Some organization data exports contain nothing but the data of the member who requested them. The Compliance API activity feed (`GET /v1/compliance/activities`) marks those exports with `member_own_data` in the optional `scope` field of the `org_data_export_started` and `org_data_export_accessed` activities. A missing `scope` has two possible explanations: the export was of some other breadth, or the record predates the introduction of the field.

```json
{ "type": "org_data_export_accessed", "scope": "member_own_data" }
```